**Same cluster, two installs, one shut down. How many fingerprints?**

*Claude Enterprise MCP tunnel check. Both installs of the tunnel live in one Kubernetes cluster, and one has been stopped. Print once?*

Print twice. The list of certificate authorities (CAs) in use covers each install of the tunnel. Being stopped doesn't exempt an install, and neither does sharing a cluster or a host with another one. The engineer prints the CA fingerprint for each of them.

Added hosts work differently: a host that was added to an install uses its first host's CA, so it brings no separate CA to the list. The finished list goes to an Owner, who compares it with **Certificates** on the tunnel's page.